**SKILL.md and the anatomy of a skill (skill-creator)**

SKILL.md is the only required file in a skill directory, according to the skill writing guide in the skill-creator skill from Anthropic's anthropics/claude-plugins-official repository. It has two parts: YAML frontmatter, in which `name` and `description` are required, and Markdown instructions. Beside it, a skill may carry optional bundled resources in three folders. `scripts/` holds executable code for deterministic or repetitive tasks, `references/` holds docs that are loaded into context as needed, and `assets/` holds files used in output, such as templates, icons and fonts.